**Q: My nightly review agent forgets yesterday's findings. Can one function cover both the first run and later runs, with a different spending limit for each?**

It can. The Claude Cookbook's scheduled repository reviewer (Claude Agent SDK for Python) drives both choices from one value, `resume_session_id`. It is `None` on a cold run, meaning a run with no earlier session, and the persisted session id on a follow-up.

```python
FIRST_RUN_BUDGET_USD = 0.25
FOLLOW_UP_BUDGET_USD = 0.20

options = ClaudeAgentOptions(
    max_budget_usd=FOLLOW_UP_BUDGET_USD if resume_session_id else FIRST_RUN_BUDGET_USD,
    resume=resume_session_id,
)
```

A resumed run starts with the prior findings and everything the reviewer read already loaded. The id to persist is the `session_id` of the previous run's final `ResultMessage`. Note that a run stops once spend has already exceeded `max_budget_usd`, so a cycle can end over the cap.